**S3 bucket for EFS: any AWS-specific advice before I file the infrastructure ticket?**

Put two items in the ticket. The first is the region. Enterprise Frontier Safeguards (EFS, in beta on Claude Platform) works with a set of supported AWS regions, and among them Anthropic recommends `us-east-1` for the Amazon S3 bucket.

The second is outside access. Anthropic reads and writes the bucket, so find out whether your AWS organization blocks outside accounts with resource control policies (RCPs). If it does, request an exception for Anthropic's AWS account, and ask for it early. An AWS organization without such a block doesn't need this request.